Sometimes only one claim inside a JSON Web Token is secret, such as `api_key` in a `SERVICE_JWT` variable, while sandboxed commands in Claude Code should read the remaining claims. Listing that claim hides it and leaves the others intact. Only top-level payload claims can be named, the list needs one name or more, and `decode` must be set. With no matching claim, Claude Code warns and leaves the variable unmasked. The list is the `maskClaims` field of a `sandbox.credentials.envVars` entry:

```json
{"name": "SERVICE_JWT", "mode": "mask", "decode": "jwt", "maskClaims": ["api_key"]}
```